`uvx --from "mcp[cli]==2.4.0" mcp run /path/to/server.py` is a start command for a Python MCP server that suits user scope in Claude Code. User scope runs the command in every project you open, so it has to work from any folder. `uvx` installs the MCP Python SDK in a temporary environment, so the server neither needs nor changes anything in the project. `==2.4.0` pins the tested version, and `[cli]` adds the SDK's command-line tools. The full path, which you replace with your own, lets `mcp run` locate the file from any project.

```bash
claude mcp add --scope user rooms -- \
  uvx --from "mcp[cli]==2.4.0" mcp run /path/to/server.py
```